The Claude Managed Agents server for a Kubernetes sandbox install can sit in three places, and each has its own key. On `api.anthropic.com` or another public base URL, use `public: true`. Inside the cluster, use `pods` with the server's `namespace` and `matchLabels`. At a private address outside the cluster, use `cidr`, such as `10.20.0.5/32`. The last two go with `port` for the server's port. Naming none or more than one location is refused. All of these keys live under `egress.cmaServer` in the `cma-sandboxes` chart's settings.